If changing an environment variable has no effect on how much the Anthropic TypeScript SDK logs, look at how the client is constructed. A level set in code overrides a level set in the environment. For instance, a process started with a quiet level in `ANTHROPIC_LOG` still gets every log message from the client shown here, and that output might expose sensitive data from request and response bodies. The setting that wins is the `logLevel` client option.

```typescript
const client = new Anthropic({
  logLevel: "debug" // overrides ANTHROPIC_LOG
});
```